**My impression is that the retailers winning with AI began with a big company-wide rollout. Is that what Anthropic saw?**

Anthropic reported the opposite order. In "How leading retailers are turning AI pilots into enterprise-wide transformation", it observed that the organizations pulling ahead each started with a specific operational problem, proved value within weeks, and expanded from there. Broad deployment came after a focused start. The article illustrates the pattern with three companies: Shopify, which uses Claude to power its Sidekick assistant for merchants; L'Oréal, which built a multi-agent system around Claude; and Lotte Homeshopping, which deployed an AI assistant for partner suppliers.